In the new version of projects in Claude (beta), whether a project is private or shared decides if the scientific research tools work there. A project that is private to the user supports them, while a shared project doesn't yet. The tools in question are Claude Science, itself a beta feature on Pro, Max, Ultra, Team and Enterprise plans.